**I already parse the claude.ai chat-messages endpoint. How much of that parser carries over to local session messages in the Claude Compliance API?**

Your switch on the block type carries over. Content blocks from `GET /v1/compliance/apps/sessions/local/{local_session_id}/messages` are discriminated on `type`, with the same three values as the claude.ai chat-messages endpoint: `text`, `tool_use` and `tool_result`.

Two differences need handling. First, the tool variants (`tool_use` and `tool_result`) omit `integration_name` and `mcp_server_url`, so your parser must not require those fields. Second, `text` blocks carry a boolean `truncated` flag:

```json
{"type": "text", "text": "Hello", "truncated": false}
```